`disabled_admin_request_types` lists the kinds of request that members cannot send to their admins, such as `enable_connector`. `support_contact_designated_groups` lists the IDs of the groups whose members can contact Anthropic's support team, under the admin setting "Message the Anthropic team". Both are `string_list` settings in the Compliance API response for `GET /v1/compliance/organizations/{organization_id}/settings`.

```json
{
  "type": "string_list",
  "name": "disabled_admin_request_types",
  "value": ["enable_connector"]
}
```